A freelance engineer is adding a deep-research feature to a furniture maker's sourcing tool. The client's Anthropic account still runs under older terms in which no request data is retained, and the engineer assumes any Claude model can be called under them, including Claude Fable 5.2 (`claude-fable-5-2`).

That assumption doesn't hold. The older terms are legacy zero data retention, or Legacy ZDR, and Claude Fable 5.2 isn't available under them. The model has its own requirement: 30-day data retention. The single exception is express authorization from Anthropic.

Before writing the integration, the engineer takes the question to the client. Using Claude Fable 5.2 means either accepting 30-day retention or holding Anthropic's express authorization to use the model under Legacy ZDR. The Claude Platform documentation has the details under Model-specific data retention requirements.